The front-desk bot at a coworking space splits its instructions across two roles. House rules go in a `system` message named `policy`, and formatting notes go in a `developer` message named `style`. The engineer trying Claude with the OpenAI SDK asks whether converting one role into the other would change anything.

It would not. Anthropic's OpenAI SDK compatibility layer, meant mainly for testing and comparing models, treats the two roles alike. Messages with either role move to the beginning of the conversation and become part of the initial system message. Their `content` is fully supported, so both sets of instructions arrive. Their `name` field is ignored, which means the labels `policy` and `style` do nothing. A label that matters can be written into the `content` text itself.